# Questions and Answers: Prompts and Credentials in the Claude Code Base Action

These questions concern `anthropics/claude-code-base-action`, the GitHub Action that runs Claude Code inside a workflow.

**Why are `prompt` and `prompt_file` both marked as not required?** Either one can supply the task. `prompt` holds the text itself, and `prompt_file` holds a path to a file containing it. One of them has to be provided, and they cannot be used together.

**Which static credentials are accepted?** There are two: `anthropic_api_key`, for direct Anthropic API authentication, and `claude_code_oauth_token`, a Claude Code OAuth token that serves as an alternative to the key.

**What do the workload identity federation inputs hold?** Federation replaces the static credential with a short-lived access token, and five inputs configure it, each defaulting to an empty string:

| Input | Meaning |
| --- | --- |
| `anthropic_federation_rule_id` | Rule ID (`fdrl_...`); requires `id-token: write` |
| `anthropic_organization_id` | Anthropic organization UUID |
| `anthropic_service_account_id` | Service account (`svac_...`) the federated token acts as |
| `anthropic_workspace_id` | Workspace ID (`wrkspc_...`) |
| `anthropic_oidc_audience` | Audience for the GitHub OIDC token request |

**Which of them does the README's federation example use?** It passes the first three, with placeholder values, to `anthropics/claude-code-base-action@beta` along with `prompt`, and it gives the job two permissions:

```yaml
permissions:
  contents: read
  id-token: write
```

The workspace ID and the OIDC audience do not appear in that example.